**Where the `Couldn't delete` message comes from in Claude Code**

A message reading `Couldn't delete`, with a list of items, appears when Claude Code tried to clear a project's local data and failed on some of it. The listed items are the ones it was unable to remove. The command that produces this message is `claude purge`, which wipes what Claude Code stores on the computer for a project, such as session transcripts, auto memory, and prompts typed in that project. Versions earlier than v2.1.288 called it `claude project purge`.